Search terms in request URLs are one exception to customer-managed encryption key (CMEK) coverage on Claude Enterprise. Some searches send what was typed as part of the URL, so the terms might be recorded in logs outside the organization's key. Preserved records are another exception: in three narrow cases, Anthropic can preserve specific records, and those are encrypted with Anthropic's key.